**Glossary: terms from Anthropic's Q&A with Cursor co-founder Michael Truell**

Cursor is an AI coding platform. Each entry reports how Truell used the term.

**Eras of AI coding.** Truell's sequence has four stages: first the tab era, next the assistive editor era, then the coding agents era, and now remote agents.

**Tab.** This feature, among Cursor's earliest, predicts the next set of things a programmer is going to do across a codebase. Truell gave it as a case where fast versions of Anthropic models were important.

**Fast versions of Anthropic models.** Access to these was one of two Anthropic API features that Truell said mattered for agentic coding. He called that access big for making coding agents useful.

**Prompt caching.** The other API feature he named was prompt caching, and he tied it to task length: "Prompt caching is incredibly important for models doing longer and longer range work."

**A computer for the agent.** When discussing the remote agents era, Truell said one of the important blockers to tackle is giving coding agents their own computer.

**Programmatic use.** Truell contrasted this with interactive use and said Cursor was seeing people use coding agents both ways. He gave four programmatic examples:
1. Agents fix issues in an issue tracker automatically.
2. They address customer bugs as those come in.
3. They upgrade dependencies when upgrades are needed.
4. They patch security issues as the issues are found.